# Flash cards: fields on a Plugins API plugin object

These cards cover the records that the Plugins API returns to Claude Enterprise organizations when listing plugins, the packages that extend Claude for members.

**Card 1. How is a record identified?**
It has `"type": "plugin"` and an `id` starting with `plugin_`. A `name` like `sales-toolkit` appears with a `display_name` like `Sales Toolkit` and a `description`.

**Card 2. What wraps the records?**
A list response places them in `data` and puts a `next_page` token alongside.

**Card 3. Which fields carry a manifest version and dates?**
`manifest_version` holds a value such as `"1.4.0"`. `created_at` and `updated_at` hold timestamps such as `2026-09-01T17:04:11Z`.

**Card 4. Which fields concern ownership and access?**
These are `owner`, `marketplace_id`, `created_by`, `organization_installation_preference` and `organization_installation_preference_inherited`.

**Card 5. What is inside the plugin?**
`components` lists entries with `type`, `name` and a `description` that can be null:

```json
{ "type": "mcp_server", "name": "crm", "description": null }
```

A `skill` is another component type. `reach` (for example `"remote"`) and `content_scan` also describe contents.

**Card 6. What does `content_scan` hold?**
It holds `status`, `assessment` and `reason`. Requests with the beta header `anthropic-beta: ce-plugins-2026-09-01` receive `reason` values with hyphens instead of underscores.

**Card 7. `served_version_pinned` is `true`, and `served_version_id` doesn't match `latest_version_id`. What does that mean?**
Members get an earlier, pinned version. A newer one has been stored and is not being served.

**Card 8. Which scope can change the served version?**
`write:plugins` can. The same scope creates plugins and versions, deletes plugins, sets or removes installation settings, and sets a marketplace's default. It gives no read access, so it cannot fetch the records on these cards.